Claude Haiku 5.5, as the destination of a mid-conversation model switch, keeps reasoning from Claude Haiku 4.5, Claude Sonnet 5, Claude Opus 4.8 and earlier models. It cannot read `thinking` blocks from Claude Opus 5, Claude Opus 5.5, Claude Sonnet 5.5 or any Claude Fable or Claude Mythos model. The Claude API drops those with the reason `model_binding_mismatch` and returns 200, and the status is the same whether `prefix_mismatch_behavior` is `"error"` or `"drop_block"`.